**How to draft an investment memo with Claude for Word**

Claude for Word, Anthropic's add-in for Microsoft Word, can build out investment memos and finance writeups inside the open document. It is generally available on Pro, Max, Team, and Enterprise plans.

1. **Draft a section from a filing.** With the company's 10-K annual report uploaded, ask: "Draft the Investment Thesis section with three points, pulling the numbers from the uploaded 10-K."

2. **Fill the table.** Name the metrics and the period: "Populate the summary table with revenue, gross margin, and FCF for the last three years." FCF is free cash flow.

3. **Sharpen weak passages.** Follow-up feedback can identify the passage and the data to use in it, as in "Too generic on point two. Use the customer count from the deck."

4. **Add what is missing.** New content takes one prompt: "Add a fourth risk addressing customer concentration." If a term drifts through the memo, ask Claude to "Define this term and use it consistently throughout."

5. **Handle reviewer feedback.** Claude can work through comment threads, editing the text that a comment is anchored to and replying with what it changed. Try "Address the partner's comment on the Risks section."

6. **Review the edits.** In tracked changes mode, each edit arrives as a revision to accept or reject in Word's review pane. Always read a revision before you accept it.

Throughout the process, use appropriate permissions and access controls, and maintain human oversight of any memo that will reach a client. Claude for Word is not recommended for replacing financial judgment or for audit-critical documents without verification.